Amara, a QA lead, handles every "not sent" answer in her Claude Code mod's alert code, yet sometimes neither her success branch nor her not-sent branch runs. In one case she had passed the number of failing tests directly as the message.

`$.ui.notify(text)`, the mods API call that sends a terminal notification, normally resolves to an object with `isSent` set to `true` or `false`. In three cases it rejects instead of resolving:

- `text` isn't a string.
- Another mod's hook on `ui.notify` returns `{ deny }`.
- Writing to the terminal fails.

Her code therefore needs a string and a rejection handler. In this JavaScript, `failures` is her own count, and the second argument to `then` handles a rejection:

```javascript
const text = failures + ' tests failing'
const fallBack = () => $.ui.toast(text)
$.ui.notify(text).then(sent => {
  if (!sent.isSent) fallBack()
}, fallBack)
```